An incident-response agent built on Claude Sonnet 5.5 shows its thinking text in a side pane. After a declined request moves to Claude Sonnet 5, the pane goes blank. The request sets `thinking` to the type `between_tools` and uses server-side fallback, the Claude API beta (header `server-side-fallback-2026-07-01`) that retries refusals on another model.

The blank pane is expected. When a Claude Sonnet 5.5 request with `between_tools` falls back to Claude Sonnet 5, that attempt runs with the following setting and produces no thinking text:

```json
"thinking": {"type": "disabled"}
```

Repeating `between_tools` on the backup's entry in the `fallbacks` list is no remedy, since an entry's `thinking` is not allowed to have that type. The agent's interface should allow for an answer that arrives without thinking text.